A script that manages memory stores on Claude Platform on AWS needs one AWS IAM action, prefixed `aws-external-anthropic`, for each kind of call it makes:

| Task | Route | Action |
| --- | --- | --- |
| Make a store | `POST /v1/memory_stores` | `CreateMemoryStore` |
| Enumerate stores | `GET /v1/memory_stores` | `ListMemoryStores` |
| Read a store | `GET /v1/memory_stores/{id}` | `GetMemoryStore` |
| Modify a store | `POST /v1/memory_stores/{id}` | `UpdateMemoryStore` |
| Archive a store | `POST /v1/memory_stores/{id}/archive` | `ArchiveMemoryStore` |
| Remove a store | `DELETE /v1/memory_stores/{id}` | `DeleteMemoryStore` |